A row of the Claude Code status line that ends in `…` has been cut off. Claude Code adds spacing on each side, so each line should stay four or more columns short of the terminal width, meaning 76 columns at most in an 80-column terminal. Extra horizontal spacing configured through `padding` lowers the limit further by twice its value, so a `padding` of `2` brings 76 down to 72. In Bash, the base limit comes from the `COLUMNS` environment variable:

```bash
max_width=$((COLUMNS - 4))
```